Context editing and compaction, two ways of shrinking history, target the same long Claude API conversations that a message thread does. A thread lets calls after the first upload only new messages. Where a thread excludes such a lever and the workload needs it, the thread and the lever are measured as alternatives. Anything offered in the excluded lever's place changes what the model reads, so recall has to be checked on the eval, the workload's quality test, once more.